A ferry operator's platform team is building a drop-down for staff who register the logins that Claude uses. They need to know which kinds to offer and how the choice appears in the request.

For a Claude Tag Bundle, the Claude Tag API (beta, Claude Enterprise organizations only) can add, update and delete four credential types:

- `bearer` for HTTP headers
- `basic` for a username and password sent with HTTP Basic authentication
- `gcp_service_account_key` for a Google service account
- `oauth2_jwt_bearer`

The selected name goes in `auth.type`. The fields of that type sit beside `type` in the same `auth` object, with no extra level of nesting. A staff member who picks `basic` produces this:

```json
{
  "type": "basic",
  "username": "YOUR_USERNAME",
  "password": "YOUR_PASSWORD"
}
```

The form can therefore swap its inputs on selection and merge them into one flat object.